**Q: Our Claude API telemetry destination uses an exclude list. I figured new workspaces would stay out until someone opted them in. Right?**

It's the reverse. On a telemetry destination in the Claude API (beta), `workspaces.type` set to `"exclude"` means the destination covers every workspace of the organization except the ones on its list. A workspace created later isn't on the list yet, so it is covered from the start and stays covered until you add it to the list.

If you want opt-in behavior, choose `"include"` instead, which covers the listed workspaces and no others. Keep `"exclude"` for cases where broad coverage is the goal and only specific workspaces should be left out.